To estimate how much revenue a company could draw from its market, an equity research initiation report narrows from total addressable market (TAM) in 2030 to serviceable TAM, then to the company's realistic share, and finally to implied revenue potential. Before that, it presents current TAM for 2025, projected TAM for 2030, the CAGR, a split by segment and a TAM growth chart. The report template of Anthropic's initiating-coverage skill (equity-research plugin, anthropics/financial-services on GitHub) sets this out under the heading Total Addressable Market.